`IP validation failed` is the log message that `mcp-proxy`, the proxy in the Claude Enterprise MCP tunnel stack, can write for an MCP server's address. The right response is to check whether the address is legitimate, as one in a Kubernetes Service range outside RFC 1918 would be, and only then add it to `upstream.allowed_ips`. IP validation itself should stay on. It protects the proxy against server-side request forgery, and either `disable_ip_validation` or an allowed range of `0.0.0.0/0` removes that protection.